"Pause scans," in a project's menu, stops continuous monitoring in Claude Security (beta, Enterprise plans), and the owner or anyone with the Full role can click it. It is relevant to projects moved from the earlier version with a scan schedule on. Those normally started continuous monitoring, Claude's ongoing review of the project's code, by themselves within a day or two after the move, charged at token cost. Some arrived paused instead, for example when another project already covers the same code, so each one is worth checking.